# Change ticket: enable IP allowlisting before the new data center goes live

**Organization type:** Claude Platform. **Feature status:** beta, so settings and behavior can change.

**Summary.** An IP allowlist limits covered requests, including Claude Console access and calls to endpoints such as Messages, to the IP ranges that an admin or owner lists. This ticket turns it on for the whole organization.

**Where the work happens.** The Security page of the Claude Console, at platform.claude.com/settings/security.

**Inventory, due before the change window.** To avoid a lockout, collect the public IPv4 and public IPv6 addresses of every network that servers, CI, and users connect from:

- both data centers, old and new
- CI systems
- offices, VPNs, and proxies
- the workers of any self-hosted sandboxes

**Format for submissions.** Teams send either single addresses or CIDR ranges, which describe a block of addresses with a prefix length. The broadest range allowed is `/8` for IPv4 and `/32` for IPv6. The implementer can enter several values in one go by separating them with commas and pressing Enter:

```
203.0.113.5, 203.0.113.0/24, 2001:db8::/32
```

The combined inventory must fit in 1,000 entries.

**Steps.**

1. Switch on the **IP allowlist** toggle. Traffic is unaffected at this point.
2. Add the inventory, including the implementer's own network.
3. Click **Save** and confirm. Only this step commits the change.

**Verification.** A saved change can need up to 15 minutes to apply, so a request that succeeds two minutes after saving doesn't prove that its network is on the list. Run the tests once that period has passed.